An author who writes an Agent Skill's helper script in Ruby may want the agent to run it with a single command, `ruby scripts/extract.rb`, with no separate manifest file or install step. The way to get this is to declare the gems inside the script, which lives in the skill's `scripts/` directory. Bundler, included with Ruby since 2.6, supports inline declarations through `bundler/inline`:

```ruby
require 'bundler/inline'

gemfile do
  source 'https://rubygems.org'
  gem 'nokogiri'
end
```

The code below this block can then use Nokogiri, for example `Nokogiri::HTML(html)`.